**Q: My understanding is that searching Evernote from Claude only works if I remember the exact words in the note. Right?**

No, keywords are only one of two options. The Evernote plugin's listing in the Claude marketplace says that the Evernote MCP server, which connects your Evernote account to AI tools, can search by keyword or by meaning. Keyword search uses Evernote's search grammar, which lets you filter by notebook, tag and date. Semantic search, meaning search by what a note is about, surfaces notes even when you can't remember the words you used. The first kind suits a case where you know the notebook, tag or date involved, and the second suits a case where you only recall the subject.